Tomorrow morning a licensing attorney has a call with a vendor. Past reviews told him a clause was risky without offering words to send back, and one overlooked that two clauses did not fit together.

Before Claude delivers a memo under the ip-clause-review skill, in Anthropic's claude-for-legal ip-legal plugin, a quality checklist addresses both problems. The memo counts issues under four markers, 🔴 🟠 🟡 🟢, and groups clauses from Critical to Low. Every 🔴 and 🟠 issue must come with specific replacement language, which gives the attorney text to negotiate from.

The checklist also requires that cross-clause consistency was checked, not just each clause on its own. The skill's reason is that "IP clauses fail as a system." For example, it asks whether the indemnity covers what the warranty promises, because "a warranty without indemnity is a promise without a remedy."